**Letting users migrate their design systems off claude.ai/design**

For members of a Team or Enterprise organization to migrate their design systems, an admin should confirm that both Artifacts and Design systems are switched on in Organization settings > Artifacts. An Enterprise organization starts with Design systems off, so it may need to be turned on. The check is time-sensitive, since it should happen before the closing of standalone Claude Design, the version that runs at claude.ai/design.